A travel-pricing company runs its agents on a shared Kubernetes cluster in Azure. The cluster has a DNS service on every node and a blanket network rule that lets pods look up names. The platform team wants all agent traffic to leave through one proxy and asks what to fix in the cluster first.

The proxy is `cma-egress`, the egress gateway for self-hosted Claude Managed Agents. Three cluster conditions call for preparation before it is turned on, and this team has all three:

- **Azure Kubernetes Service (AKS):** The cluster must meet the AKS requirements for `gateway` mode.
- **Node-level DNS:** Turn it off on the nodes that run sandboxes. A sandbox that can reach it fails its startup checks.
- **Your own network policies that allow cluster DNS:** Exclude sandboxes from those policies.

The later install commands run from the top directory of the installed release's archive, with OpenSSL 3.0 or later.